Patent freedom-to-operate (FTO) work commonly uses a clean-team designation, according to the matter-workspace skill in Anthropic's ip-legal plugin (claude-for-legal repository). A second designation, heightened, prompts extra care in cross-matter settings, and the third is standard. These three options are the confidentiality levels asked about during the intake interview for `/ip-legal:matter-workspace new <slug>`, the command that creates a matter workspace.